The work item's `secret` (`Secret` in C# and Go) is required when a self-hosted Claude Managed Agents worker (beta) serves a session with attached memory stores. With memory support enabled, a work item for such a session that arrives without the value fails. The worker does not fall back to running the session with no memory. If your own code launches the worker, forward the work item's secret to it.